A freelance programmer is building a tool for a sales coach who wants call text labeled as upbeat, flat or unhappy. He has the transcript text and needs the function that turns it into a label.

The sentiment example in the Zoom plugin's RTMS skill (anthropics/knowledge-work-plugins) supplies `analyzeSentiment(text)`. It sends a POST to OpenAI's chat completions endpoint, authenticates with `OPENAI_API_KEY` as a Bearer token, asks the model `gpt-3.5-turbo` to classify the text as positive, neutral or negative, and returns the content of the first choice.

```javascript
async function analyzeSentiment(text) {
  const response = await fetch('https://api.openai.com/v1/chat/completions', {
    method: 'POST',
    headers: {
      'Authorization': `Bearer ${process.env.OPENAI_API_KEY}`,
      'Content-Type': 'application/json'
    },
    body: JSON.stringify({
      model: 'gpt-3.5-turbo',
      messages: [{
        role: 'user',
        content: `Analyze sentiment (positive/neutral/negative): "${text}"`
      }]
    })
  });
  const data = await response.json();
  return data.choices[0].message.content;
}
```

He is not tied to that provider. A comment in the example reads "Use any sentiment API (OpenAI, HuggingFace, etc.)".